Pick a fresh name when replacing an Amazon S3 bucket that you deleted after a workspace had used it for customer-owned storage in the Enterprise Frontier Safeguards (EFS) beta. Re-creating the bucket under its former name is the step to avoid, and setting up a new bucket is the route to take. The restriction lasts as long as the Claude Console still lists the deleted bucket's storage destination.